An external key config that already exists in an Anthropic organization can be brought under Terraform management by importing it. You pass its identifier, which is a tagged ID prefixed `ekey_` or, on Claude Platform on AWS, an AWS KMS key's ARN, to `terraform import`. The Anthropic Terraform provider then tracks it as an `anthropic_external_key` resource.

```shell
terraform import anthropic_external_key.example_external_key '<external_key_id>'
```